**Bedrock is the only way to get Claude through our AWS billing, right?**

No, there are two AWS routes, and both let you keep the account and billing that you already have. They differ in who operates the service.

- **Amazon Bedrock** is operated by AWS, inside the AWS security boundary.
- **Claude Platform on AWS** is operated by Anthropic and billed through AWS Marketplace.

Despite the "on AWS" in its name, the second option is run by Anthropic, with AWS Marketplace handling the billing. If you want AWS as the operator, that points to Amazon Bedrock. If you want Anthropic as the operator while paying through AWS Marketplace, choose Claude Platform on AWS.